A ferry operator's engineer needs to load a token from an Owner into Kubernetes so the installer can create certificates for claude.ai's link to a crew-roster server. An object from an earlier attempt may still be there, and an accidental empty entry would be easy to miss.

A Claude Enterprise MCP tunnel that uses the setup token option (it relies on the beta tunnel certificate API) keeps the token in the `tunnel-setup` Secret. Run this in bash or zsh, and paste the token at the prompt:

```bash
kubectl -n mcp-tunnel delete secret tunnel-setup --ignore-not-found
(
  printf 'Setup token: '; read -rs TOKEN; echo
  [ -n "$TOKEN" ] && printf %s "$TOKEN" |
    kubectl -n mcp-tunnel create secret generic tunnel-setup \
      --from-file=setup-token=/dev/stdin
)
```

The first line clears any earlier Secret. The `[ -n "$TOKEN" ]` test creates the new one only when something was entered. Success prints `secret/tunnel-setup created`. If the install has another name, use it in place of `mcp-tunnel`.